Claude on Amazon Bedrock can end a response for several causes: it may want a tool called, it may have nothing more to say, it may run into the output limit, or it may reach a stop sequence that the developer set. Each cause is reported as a short string, respectively "tool_use", "end_turn", "max_tokens" and "stop_sequence". These strings are among the values of the response's stop reason, the `stopReason` field.